**Q: I edited my agent's prompt in Claude Managed Agents. Sessions I start by hand pick up the change, but the cron runs still act like the old prompt. What's going on?**

Updating an agent writes a new agent version, and sessions that you start manually use the latest one. A deployment, the object that starts sessions on a cron schedule, works differently: it keeps the agent version that it pinned at create time. A prompt edit alone therefore never reaches scheduled runs.

To move the deployment forward, call `deployments.update` with the bare agent ID, which means "latest version". That re-pins the deployment. In Anthropic's Sentry triage quickstart, in the claude-quickstarts repository, `deploy.py` makes this call.